Copying every DLL from the SDK's bin folder, not just some of them, is the Zoom plugin's fix for a Zoom SDK app that reports "DLL not found", a problem it attributes to missing files. Adding COOP/COEP headers on the server is its fix for a SharedArrayBuffer error, where absent headers are the possible cause. The two remedies are listed in the plugin's "SDK Logs & Troubleshooting" reference in Anthropic's knowledge-work-plugins repository.